**plan-payroll: the cash check and a single forecast**

Anthropic's plan-payroll skill, in the Small Business plugin, sets two rules about its cash forecast. First, Claude must run Step 1, the cash-flow-snapshot check of whether payroll is covered, even when the owner says to "just run payroll." The skill's reasoning is that the check takes thirty seconds and is the reason the chain exists. Second, Step 3, where payroll-prep stages the run, must not recompute the forecast. It reuses the Step 1 result, giving "One set of cash numbers, from one place."